The Microsoft BAA (Business Associate Agreement) is the extra HIPAA readiness requirement for Claude in Microsoft Foundry deployments hosted on Azure. HIPAA readiness is Anthropic's arrangement for organizations that handle protected health information (PHI). An Azure-hosted deployment needs this agreement with Microsoft on top of a BAA with Anthropic and the HIPAA configuration enabled on the Azure subscription. Meeting all three requirements still leaves Claude Code through Foundry uncovered, so PHI stays out of those sessions.